Core features of the Zoom Video SDK for Windows are reached through getter methods on the `IZoomVideoSDK` interface. Per the Zoom plugin's Windows API reference in anthropics/knowledge-work-plugins, mic and speaker control comes from `getAudioHelper()`, and camera and video control from `getVideoHelper()`. User management is behind `getUserHelper()`, screen sharing behind `getShareHelper()`, cloud recording behind `getRecordingHelper()` and chat messaging behind `getChatHelper()`. For custom signaling, the application obtains an `IZoomVideoSDKCmdChannel*` by calling `getCmdChannel()`. The variable `sdk` below is an `IZoomVideoSDK*`.

```cpp
IZoomVideoSDKChatHelper* chat = sdk->getChatHelper();
IZoomVideoSDKCmdChannel* cmd = sdk->getCmdChannel();
```